A systems engineer has cloned the Python reference server for the Claude in Office `/bootstrap` endpoint, found in Anthropic's `anthropics/financial-services` repository under `claude-for-msft-365-install/examples/python-bootstrap`. He wants it to check tokens from his company's real Microsoft directory, but he doesn't know the identifier of the company's Entra tenant.

The example includes a helper script, `get_tenant_id.py`, that finds the tenant ID from a company email address. The full sequence is:

```bash
pip install -r requirements.txt
# Find your tenant ID:
python get_tenant_id.py you@yourcompany.com
export TENANT_ID=<your-tenant-guid>
python app.py
```

He puts his own work address in place of `you@yourcompany.com`. The tenant ID is a GUID, and it goes into the `TENANT_ID` environment variable in place of `<your-tenant-guid>`. The last command, `python app.py`, starts the FastAPI server, which validates callers' Entra ID tokens.